**Keeping a launch or event on track across threads**

A launch or event spreads over many threads, and someone has to follow where decisions end up, update the trackers, remind owners when dates draw near and call out anything that has slipped. Claude can take on all four tasks in a channel without being asked each time. In Claude Tag this is coordination work, one of the forms that a standing responsibility (an ongoing job Claude carries out on its own) can take.